An overnight job may want more attempts after a 529 overload, while an interactive tool may prefer fewer so that it can report failure sooner. Both needs are met by a setting, because retry handling with exponential backoff for Claude API 429 and 5xx errors is already part of the Anthropic SDKs. A 429 caused by the monthly spend cap keeps failing until access resumes, regardless of the count. The option to adjust is `max_retries`, which is 2 unless changed.